One worker process in a genealogy service sits idle all afternoon. It started an agent that reconciles thousands of family records, and it does nothing else until that agent returns. The developer's fix so far has been to add more workers.

The agent runs on Claude Fable 5, where autonomous runs can extend for hours. A harness, meaning the code that launches and supervises the agent, fits poorly with runs of that length if it blocks while waiting.

The change to consider is restructuring the harness so that it checks on runs asynchronously. Scheduled jobs are one way to do this: the service starts the reconciliation, releases the worker, and a job that fires on a schedule looks in on the Claude Fable 5 run to see where it stands.